When a Claude API beta request supplies an External Key ID and the organization has no active External Key under that ID, the response has status 400. To find which part of the request is at fault, read the error message, since it names the field. The error code is `external_key_not_found`, paired with the details type `BetaExternalKeyNotFoundErrorDetails`.